**Calling for help: tools and advisors in Claude Managed Agents**

An agent in a Claude Managed Agents session does not do everything through text. It calls tools, spawns subagents and consults an advisor, and each of these leaves a recognizable event.

Tool calls come in three kinds. A built-in tool from `agent_toolset_20260401` is announced by `agent.tool_use` and answered by `agent.tool_result`. An MCP tool follows the same pattern with `agent.mcp_tool_use` and `agent.mcp_tool_result`. A custom tool breaks the symmetry: the agent emits `agent.custom_tool_use`, and the answer travels from the client to the session as `user.custom_tool_result`.

Every one of the three call events includes `evaluated_permission`. On built-in and MCP calls it takes the value `allow`, `ask` or `deny`, and an `evaluation` field usually accompanies it, though code should not assume that field is present. On a custom call, `evaluated_permission` is an instruction to the client. An inventory service that exposes a stock lookup as a custom tool reads the field first, and only then knows whether to perform the lookup and send the result.

Subagents and advisors appear as threads instead of tool events. `session.thread_created` announces a subagent thread spawned in a multiagent session, and the same type announces the start of an advisor consultation. The thread name `anthropic.advisor` identifies the consultation. The field `workflow_run_id` does not help to tell these two apart, since it is `null` for both and holds a run's id only on threads that a workflow run created.